Thinking titles are short status lines that tell a user what Claude is working on while it thinks. They stream during the reasoning, so an interface can show progress through a long wait. The feature is in beta and runs on select Claude models, including `claude-opus-5-6`, `claude-sonnet-5-6` and `claude-haiku-5-5`. Each Messages API request that asks for titles has to carry the beta header `thinking-display-titles-2026-12-01`. If the header is missing, the thinking display value `"titles"` returns a 400 error.